The "Prompt evaluation" module sits second in "Claude on Google Cloud", the Claude Academy course on Claude through Google Cloud's Vertex AI. After an introductory lesson with the same name as the module, it presents A typical eval workflow ("eval" is short for evaluation), Generating test datasets, Running the eval, Model based grading, and Code based grading. A quiz on prompt evaluation finishes it.